**I'm about to hand a teammate a `read:plugins` key for our Claude Enterprise org. I assume it only reaches what I can already see in claude.ai's admin settings, right? Members' personal plugins stay out of reach?**

No, the key reaches further than that. With the Plugins API's Download Plugin Version Archive endpoint (`GET /v1/organizations/plugins/{plugin_id}/versions/{version}/content`), a key holding `read:plugins` can download the files of plugins in members' personal marketplaces, including files that claude.ai's admin settings do not show. The same is true of the other two read scopes the endpoint accepts: `read:org_audit` on an Admin API key, and `read:compliance_org_data` on a Compliance Access Key (accepted only while the Compliance API is enabled). Your teammate would get that access along with the key.